Spring.new runs Claude on Google Cloud's Vertex AI to build custom business applications from natural language prompts. Anthropic's customer story says this setup provided the enterprise-grade security that Spring.new's customers required. CEO Amitay Gilboa explained: "Google Cloud helps us gain trust with enterprise customers. It's about building trust and allowing them to know they're doing something new but in a safer environment."